**Q: Time limit per custom tool call with the Managed Agents SDK runner?**

325 seconds. That is what the session tool runner, the Claude Managed Agents SDK helper that executes your application's custom tools in Python, TypeScript and Go, allows each call. In Go, the `ToolTimeout` setting changes the limit.

A lookup that returns within seconds fits comfortably, while a ten-minute export job does not fit the 325-second allowance. For a client that real users depend on, calls longer than the limit are a reason to write your own loop, starting from the reference custom tool loop provided for Python and TypeScript: it reads `agent.custom_tool_use` events and answers with `user.custom_tool_result`.